A travel-booking agent on Claude Sonnet 5.5 has two things to pass along after a flight search returns: the traveler typed "aisle seat, please," and the app wants to note that the fare hold ends soon. The developer's first draft joins both into one string.

On Claude Sonnet 5.5 and Claude Haiku 5.5, the Messages API request should keep them apart. The traveler's words go in a `text` block after the last `tool_result`. The application's own notice goes in a mid-conversation system message, a `role: "system"` entry following that `user` message. One block should never hold both a notice and the user's words.

```json
[
  {
    "role": "user",
    "content": [
      { "type": "tool_result", "tool_use_id": "toolu_01", "content": "3 flights found" },
      { "type": "text", "text": "Aisle seat, please." }
    ]
  },
  { "role": "system", "content": "The fare hold ends in 10 minutes." }
]
```